# Decision guide: who gets write actions through the remote Microsoft 365 connector?

Administrators of Claude Desktop on 3P have four ways to control write actions on the Anthropic-hosted Microsoft 365 connector. They apply to the service at `microsoft365.mcp.claude.com`. On a FedRAMP or GovCloud deployment, ask your Anthropic representative about write actions instead.

- **Everyone:** open the admin consent link and select **Accept**. Microsoft Entra enforces this.
- **Named individuals:** revoke the write scopes (the Microsoft Graph permissions behind write actions) for the tenant, then grant them one user at a time. Entra enforces this too.
- **No one:** revoke the write scopes in Entra.
- **Users on selected devices:** block the write tools with `toolPolicy` on all the other devices. Enforcement is in Claude Desktop managed configuration.

This `managedMcpServers` entry blocks three of the write tools:

```json
{
  "name": "m365",
  "url": "https://microsoft365.mcp.claude.com/mcp",
  "transport": "http",
  "oauth": {
    "clientId": "APPLICATION_CLIENT_ID_FROM_STEP_2",
    "tenantId": "DIRECTORY_TENANT_ID",
    "scope": "api://07c030f6-5743-41b7-ba00-0a6e85f37c17/access_as_user offline_access"
  },
  "toolPolicy": {
    "outlook_send_mail": "blocked",
    "outlook_create_event": "blocked",
    "sharepoint_upload_file": "blocked"
  }
}
```

Two cautions affect the choice.

First, revocation does not hide anything. The write tools stay visible in Claude Desktop, and calling them fails. If they should disappear from sessions, block them as well.

Second, the Microsoft 365 connector in claude.ai shares the same connector app, **M365 MCP Server for Claude**. A tenant-wide approval of write scopes made for either product gives write actions to every remote connector user in the tenant. The admin consent link approves all requested permissions, write scopes included, and so does **Grant admin consent for {your organization}** on the app's **Permissions** page.